**Q: I ran the Python insurance chatbot from Anthropic's Claude customer support guide, and every car I try gets a $100 quote. Did I break something?**

Nothing is broken. The example's `get_quote` function is a stub, meaning a placeholder that stands in for real pricing logic. It ignores its arguments, sleeps for 1 second to simulate a delay, and returns a fixed monthly premium of 100 USD:

```python
import time

def get_quote(make, model, year, mileage, driver_age):
    """Returns the premium per month in USD"""
    time.sleep(1)
    return 100
```

This function runs in your application whenever Claude requests the client-side `get_quote` tool, so changing the make, year or mileage has no effect on the number. To get real quotes, replace the body with a call to an HTTP endpoint or a database, and return the premium per month in USD.